Among the sectors that the earnings-preview skill covers in Anthropic's anthropics/financial-services repository are Financials and Healthcare, each with its own operational metrics to watch before earnings. The Financials list has four entries: NIM (net interest margin), credit quality, loan growth and fee income. The Healthcare list has three: scripts (prescriptions), patient volumes and pipeline updates. Claude uses them when building the company-specific "what to watch" framework in Step 2 of the skill's workflow.